**Zoom Scribe is for transcribing files, and live meeting media goes through something else. Correct?**

Correct. The Scribe skill in the partner-built Zoom plugin for Claude, published in the anthropics/knowledge-work-plugins repository, keeps a guardrail that separates three Zoom products by job. `scribe` is a file/storage transcription service. `rtms` is live media stream ingestion. Meeting SDK Linux is participant bot capture / raw recording. Under that division, transcribing audio held in a file or in storage belongs to `scribe`, taking in a meeting's live media stream belongs to `rtms`, and capturing or recording through a bot that is a meeting participant belongs to Meeting SDK Linux.